**`server_tool_use` and `mcp_tool_use` blocks with no result**

A `server_tool_use` or `mcp_tool_use` block in a Claude Messages API response can come with no result. That is the case when no later block in the response has the block's `id` as its `tool_use_id`. The API runs such a call when you send the next request. If you use async tools beside server tools or the MCP connector, what that next request contains depends on the response's `stop_reason`.